Which mistake hurts more when searching Claude model tiers and effort levels for a cheaper setting that meets an eval's quality floor? Wrongly rejecting a setting is the cheaper one, as the search just moves a single notch up in effort. Wrongly accepting one fixes the cost to beat and cuts the real winner from the search. Later failures on the tier below cannot reveal the luck, and the final confirmation run exposes it only after pruning has happened. That wrong acceptance, the false pass, is the expensive error.